**Operator-only authentication turned off in linked billing**

Operator-only authentication, in Claude Platform linked billing (beta), determines whether your service account alone can bill a linked customer for Claude API requests. With it turned off, only the customer's own access token can bill them. A request from the service account alone gets `403 user_profile_not_billable`, even though the customer shows as **Linked**.

- If you hold the customer's access token, send the request with it, refreshing the OAuth tokens first if it expired.
- If you hold no refresh token, or the refresh returns `invalid_grant`, link the customer again.